`/write-spec` is a skill in the Product Management plugin for Claude Cowork, shipped alongside other spec-writing skills. It interviews the product manager on a problem statement and then drafts a structured PRD (product requirements document) divided into sections. The interview and the sectioned output are already built into the skill, so it serves as a starting point for spec work. If an admin manages plugins and this one is not available yet, a plain prompt can request the same interview and draft.